Deshawn's code-review bot scans the agent's prose for phrases like "let me read that file" to guess when a tool is coming. The guesses are often wrong, and he wants the real tool name at the moment a call begins.

The Claude Agent SDK reports this directly once partial messages are enabled. A tool call starts with a `content_block_start` event whose `content_block` has the `type` `"tool_use"`, and the block's `name` field holds the tool name. In TypeScript, with `includePartialMessages: true`:

```typescript
if (message.type === "stream_event") {
  const event = message.event;
  if (event.type === "content_block_start") {
    if (event.content_block.type === "tool_use") {
      console.log(`Starting tool: ${event.content_block.name}`);
    }
  }
}
```

In Python, with `include_partial_messages=True`, he would take `content_block = event.get("content_block", {})` and read `content_block.get("name")`. The type check matters because text blocks also open with `content_block_start`.